An email-marketing tool checks animated banner ads for typos before a campaign goes out. Claude approves the opening headline but never mentions the promo code that slides in two seconds later. The banners are animated GIFs, and the Claude API uses only the first frame of an animated GIF sent as an image. The later frames play no part in the answer.

The developer should extract the frame that shows the promo code and send it as a still image. For banners whose text is all visible at the start, converting the file changes nothing. When Anthropic ran its cache duration measurement on Claude Sonnet 5.5, it replaced the job's one animated GIF with a PNG of the first frame, and the two counted as the same number of input tokens.